**Swapping the ServiceAccount token for another provider's**

A projected Kubernetes ServiceAccount token is the default identity for the setup component when a Claude Platform MCP tunnel (research preview) is installed by Helm, but a different identity provider can take its place. Suppose Vault issues the OIDC token; SPIFFE or a cloud-SDK sidecar works the same way. Declare the mount with `setup.extraVolumes` and `setup.extraVolumeMounts`, and point `api.wif.tokenFile` at the mounted path. Setup then reads the token from that location, which the chart passes along as `ANTHROPIC_IDENTITY_TOKEN_FILE`.